**What's the best way to give Claude a spreadsheet export when I need totals and group-bys from it?**

Upload the table through the Files API, then let Claude query it with code execution. Don't paste the rows into the prompt. This applies whenever the model has to compute over the data: sums, filtered counts, group-bys or date filters.

A pasted table is input on every request. In Anthropic's test, a 1,862-row CSV came to about 91,000 input tokens per request when pasted. Uploading was also more accurate there: Claude Sonnet 5 got all 25 aggregate questions right with the file and code execution, against 7 with the pasted table.